**Keeping a Foundry API key out of Python code**

To avoid writing a Foundry API key into a Python file, a developer can put it in the environment. The Anthropic Python SDK supports this for its `AnthropicFoundry` client: if the constructor is called without `api_key`, the value comes from an environment variable. The name to set is `ANTHROPIC_FOUNDRY_API_KEY`. With it in place, the following code names only the Foundry resource.

```python
from anthropic import AnthropicFoundry

# the key is taken from ANTHROPIC_FOUNDRY_API_KEY
client = AnthropicFoundry(resource="my-resource")
```